Marisol runs operations at a logistics company. Her developers want AI help with code, her analysts live in spreadsheets, and her dispatchers work in Slack. She wants one plan for all of them, and her draft budget assumes that each employee gets a private allowance that nobody else can touch.

Claude Enterprise covers the breadth she needs. It gives an organization access to Claude across chat, Claude Code, Claude Cowork, Claude Design, and tools that teams already use, including Microsoft 365, Chrome, and Slack.

Her budget assumption needs correcting, though. Claude Enterprise is priced on a per-seat, usage-based model, and the organization's consumption pool is shared across all users. Claude Code and Cowork consume tokens at a significantly higher rate than standard chat, so her developers' sessions draw on the same pool as a dispatcher's questions. Configuring spend limits early helps keep that shared usage predictable.